For Claude Sonnet 5, Anthropic's cost-optimization benchmarks on Claude Platform use two token rates: $2 USD for every million input tokens and $10 USD for every million output tokens. Costs in those measurements are, unless noted, in USD at the list prices in effect when each benchmark ran. Any Claude Sonnet 5 cost figure in the guide "Optimizing for cost and intelligence" rests on this pair of rates.